**"Start the new release" after a `keep-names.sh` rerun**

"Start the new release" is the upgrade step that stops the old stack first, and it's where a Docker Compose upgrade of self-hosted Claude Managed Agents resumes after you rerun `keep-names.sh`, the script that records database and volume names. Continue with it from the old Compose directory. One task comes before it: in each file that you overwrote in the new directory, such as `.env` or `compose.config.yaml`, redo your edits for the new release.